**Anything for Apple developers?**

*I spend my whole day in Xcode and don't want to switch editors just to get AI help. Does Claude work there, and if so, what does it do?*

Claude in Xcode is the product for this. It brings Claude into Xcode, Apple's IDE (integrated development environment), so you can stay in the editor you already use. It covers three kinds of work: code completion, debugging and refactoring. That means help while writing new code, help while tracking down a bug, and help while restructuring existing code. If you're asking your administrator for it during a Claude rollout, use the exact name Claude in Xcode, since Claude Code is a different product.